**Q: I'm writing a typed client for the Claude Compliance API. What fields should my model of a retrieved project document have?**

Model the `DocumentRetrieveResponse` object, which holds project document information for compliance responses. It has five fields:

```
id: string
content: string
created_at: string
filename: string
user: object or null
```

The `id` is the project document identifier, given as a tagged ID. The document's text is in `content`. The creation timestamp is `created_at`, a string in date-time format, and `filename` is the document's filename. Finally, `user` describes the document's creator through its own `id` and `email_address` strings. Make that last field nullable in your types, since the API can return null for it.